A data engineer designs a table to catalog the files Claude created in chats. Her first import fails because she declared every column as required and some rows arrive with empty values.

The rows come from the Claude Compliance API endpoint `GET /v1/compliance/apps/chats/generated-files/{claude_gen_file_id}`, which returns metadata for a file the assistant created via tool use. Its response has seven fields, and only two are always strings:

| Field | Type |
|---|---|
| `id` | string |
| `filename` | string |
| `claude_chat_id` | string or null |
| `created_at` | string or null |
| `md5` | string or null |
| `mime_type` | string or null |
| `size_bytes` | number or null |

She keeps `id` and `filename` as required columns and allows null in the other five.